Refactoring a data model that dozens of components depend on means updating each reference, keeping type definitions aligned and making database migrations cope with edge cases. Changes spanning many files like this have traditionally called for deep knowledge of the system. Anthropic says in its article on transitioning to agentic coding that its tool handles them by reading the whole project structure, understanding build configurations, recognizing framework conventions and staying consistent from one change to the next. That tool is Claude Code.